**Does a text editor code execution error include a message or only a code?**

*Beta Messages API, text editor code execution failures. Can I rely on there being message text?*

A message can be present, but you can't count on it. In the beta Messages API, a `text_editor_code_execution_tool_result_error` has a required `error_code` and an `error_message` that is optional and may be null. The code is one of five values: `invalid_tool_input`, `unavailable`, `too_many_requests`, `execution_time_exceeded` or `file_not_found`. Base your logic on `error_code` and treat `error_message` as extra detail. This object is the error form of the `content` in a `text_editor_code_execution_tool_result` block:

```json
{
  "type": "text_editor_code_execution_tool_result_error",
  "error_code": "file_not_found",
  "error_message": null
}
```